**Briefing: Reported AI Agent Results in Accounting and Finance (November 2025)**

Four companies working in accounting, financial support or investment appear among the examples in "Building AI agents for startups," which Anthropic published on November 3, 2025. The numbers below are the article's claims.

**Monthly close.** Campfire makes accounting software. It used Claude, through a chat interface called Ember AI, to help accounting teams finish their monthly close sooner. The timeline shrank by 3 days, time spent on bank reconciliation fell by 90%, and reporting became 50% faster.

**Manual writing.** Armanino, one of the largest accounting firms in the US, deployed Claude in Amazon Bedrock. Time spent on manual writing tasks dropped by 65%, and follow-up clarifications dropped by 60%.

**Customer support.** Gradient Labs runs an AI-powered support platform whose customers are financial institutions. On complex financial support it held resolution rates of 80-90%, and customer satisfaction stood at 98%.

**Document analysis.** BlueFlame served lean investment teams by applying Claude's vision capabilities to financial documents rich with charts and graphs. Analysis that had taken 4+ hours took minutes. The platform supported an average of 30 client queries daily and automated the simultaneous comparison of hundreds of companies.

The article files these cases under different headings. Campfire and Armanino illustrate eliminating busywork, Gradient Labs illustrates access to expertise that is hard to hire, and BlueFlame illustrates turning long analysis into minutes.